Full return on investment inside three months, with productivity up 100% in some use cases, is the outcome claimed for IG Group in Anthropic's guide to Claude for the financial industry. The return came from three sources: productivity improvements, faster speed to market and lower agency costs. The person making the claim is Olga Pirog, IG Group's Global Head of Data and AI Transformation.